One directory should mark the outer limit of everything Claude can read or change on a developer's machine. An application enforces that limit by choosing a fixed project root and testing each requested location against it before doing any file work. The test runs on the canonical form of the location, obtained by resolving what the model wrote, and anything landing outside the root gets refused. In the Claude API this rule governs the `path` input of the client-executed text editor tool, declared with the type `text_editor_20250728`, because model-written paths cannot be trusted.